**What should be the key for each entry in our Claude Tag config file: channel name, `slch_` ID, something else?**

Use Slack's own IDs. A sync built on the Claude Tag API (beta, Claude Enterprise organizations only) begins by finding each channel with them. In Python:

```python
client = anthropic.Anthropic()

page = client.beta.organization.claude_tag.slack_channels.list(
    slack_workspace_id="T01ABCD2EFG",
    slack_channel_id="C05HJKL6MNP",
)

for channel in page.data:
    print(channel.id)
```

The returned ID starts with `slch_`, and updates are sent to it. When the list is empty, set up the channel to give it an ID; in a Slack Enterprise Grid, first look for it under the Grid's ID. Compare settings only after missing channels are set up.